**Which reasoning effort the status line reports**

A Claude Code status line script can display the session's reasoning effort, one of `low`, `medium`, `high`, `xhigh` or `max`, by reading `effort.level` from the JSON on stdin. Several rules decide the value. A level placed in `CLAUDE_CODE_EFFORT_LEVEL` is what appears. An unsupported choice is replaced by the level Claude Code actually ran. A newly changed level shows up ahead of the moment it starts. Levels coming from a skill, a subagent or `ultrathink` are not reported. On a model without support for the effort parameter, the field is missing.